Suppose a PAC (proxy auto-configuration) script or OS setting answers a query for the inference endpoint with a proxy and also permits `DIRECT`. A user of Claude Desktop on 3P then opens a local Code session while that proxy is accepting no connection. In this situation the session's traffic can leave without a proxy although the app is proxied. The part making those direct connections is the agent, the Claude Code engine that Claude Desktop runs for the session.